**Q: I know Claude Tag gateway addresses can't include a path. Doesn't that rule out our authorization server, whose token URL ends in /oauth2/token?**

It doesn't, because the no-path rule applies to gateway addresses. In Claude Tag's **Federated agent access**, an authorization server's token endpoint may have a path, so this is accepted:

```
https://auth.example.com/oauth2/token
```

A token endpoint can't include a port, a query, a fragment, or sign-in details. It shares some limits with gateways too: it can't be an IP address, a private-network name, an Anthropic-owned host, or a host cloud providers use for token exchange. Enter the public address your server answers on in the **Token endpoint** field of the **Connect an authorization server** dialog.